A supervising analyst reviewing a colleague's quarterly note finds a chatty aside in the second paragraph and sees the same business line called by three different names across the pages. He wants a fixed standard to hand back rather than a matter of taste. The earnings-analysis skill in Anthropic's anthropics/financial-services repository has one, under "Professional Standards" in its writing style checklist. It lists four requirements for an earnings update: an institutional tone is maintained, terminology stays consistent throughout, no informal language appears, and financial notation is proper. The chatty aside breaks the rule on informal language and the institutional tone, and the three names break the rule on consistent terminology. Both need fixing before the report is delivered.